**What `tool_id` points to**

Inside the `caller` object of a programmatic `tool_use` block, `tool_id` holds the `id` of the code execution `server_tool_use` block that made the call. In Claude API programmatic tool calling, that `server_tool_use` block contains the code Claude wrote, so the value links a tool request to the run that produced it. It is distinct from the `tool_use` block's own `id`. Here `srvtoolu_abc123` appears in both blocks:

```json
[
  {
    "type": "server_tool_use",
    "id": "srvtoolu_abc123",
    "name": "code_execution",
    "input": { "code": "..." }
  },
  {
    "type": "tool_use",
    "id": "toolu_def456",
    "name": "query_database",
    "input": { "sql": "<sql>" },
    "caller": { "type": "code_execution_20260120", "tool_id": "srvtoolu_abc123" }
  }
]
```